`/v1/oauth/par` on `auth.claude.com` accepts an HTTP `POST` with a JSON body and starts a pushed authorization request in Sign in with Claude (beta). No SDK covers this host, so Python code calls it with `httpx`. `AUTH` is `https://auth.claude.com`, and the other constants and `client_assertion()` come from your app's setup code.

```python
response = httpx.post(
    f"{AUTH}/v1/oauth/par",
    json={
        "response_type": "code",
        "client_id": CLIENT_ID,
        "redirect_uri": REDIRECT_URI,
        "scope": "openid email",
        "state": state,
        "nonce": nonce,
        "code_challenge": code_challenge,
        "code_challenge_method": "S256",
        "client_assertion_type": JWT_BEARER,
        "client_assertion": client_assertion(),
    },
)
```

A public client drops the last two fields.